**We calculated savings ceilings for caching and batching on the Claude API. Can I report those to finance as what we saved?**

Don't present them that way. Expected savings and ceilings are planning numbers: they help you rank levers and decide which ones deserve validation. They are not results. A ceiling is an upper bound worked out before any change has been tested, and Anthropic's published expectations are directional rather than guarantees.

The results are the measurements you take when you validate each change, one at a time, and decide to keep or revert it. If finance needs something now, label the ceilings as estimates, then report the measured savings once validation is done.